**If `Messages.Create` returns without throwing, I can take it that every field in the response has the right type, correct? Using the Anthropic SDK for C#.**

Not with the default configuration. It's rare, but the Claude API might return a response that doesn't match the type the Anthropic C# SDK expects. By default the SDK doesn't throw at that point, so the call completes and hands you the object. The failure appears only if your code directly accesses the mismatched property, and then the SDK throws `AnthropicInvalidDataException`. Code that never reads that property never sees the exception.

When you'd rather learn about a mismatch upfront, call `message.Validate();` on the returned message, or turn on the `ResponseValidation` option.